It is late in a contract project, and a research associate has picked her lead binders with only a short stretch left before delivery. Several checks remain, and she must decide how to divide the time between running them and writing.

When time is short, the binder-gauntlet skill (anthropics/life-sciences repository) leaves five items until last: A10 (pose persistence across seeds and predictors), A11 (physics-lite interface metrics such as buried surface area), B5 (protease exposure), B6 (stability proxies) and B9 (immunogenicity). They come after the controls, the per-round checks and the checks before the final pick. The write-up follows, and it should always leave time for topic (9) of the validation dossier, "not checked and why". That topic is where skipped work is recorded: for example, B9 is listed under "not checked" if no HLA-II epitope predictor is available.